**`/plugin install` in the Claude Code VS Code extension**

`/plugin install` opens a plugin's install step in Claude Code's VS Code extension. Version 2.1.353 (December 18, 2026) added two forms of it there. One joins the plugin and its marketplace with `@`, and the other passes a marketplace source through the `--marketplace` flag.

```
/plugin install <plugin>@<marketplace>
/plugin install <plugin> --marketplace <source>
```